Real writing habits show up in everyday sent messages more than in a hand-picked collection of best work. A first read also arrives faster when the request is brief and open, leaving refinement for later turns. Both ideas shape how the "Write in my voice" workflow in Claude Cowork begins, with the prompt "Read my sent messages and tell me about my tone and writing style."